An administrator named Rafael sees that colleagues across several departments send Claude occasional requests in Slack, with mixed results. He has started a shared note of tips, but it has no structure, and nobody has moved past one-time asks.

Claude Academy's "Best practices for using Claude Tag" can replace that note. It explains how to work with Claude Tag across an organization and covers three topics: setting Claude Tag up where it has context, writing a task that goes well, and moving from one-off requests to work that Claude Tag runs on its own. Rafael can use the first topic when deciding where to place Claude Tag, share the second with colleagues whose requests fall flat, and turn to the third for the step his teams haven't yet taken.